**Q: How do I switch thinking off for Claude Opus 5.6 in Java? I figured leaving the setting out would do it.**

You can't switch it off. Thinking is always on for Claude Opus 5.6, Claude Sonnet 5.6 and Claude Opus 5.5. Omitting `.thinking(...)` from the `MessageCreateParams` builder in the Java SDK has the same effect as sending `ThinkingConfigAdaptive`, the mode where Claude decides when and how much to think.

An explicit attempt to disable it fails: on these three models, `ThinkingConfigDisabled` returns a 400 whatever effort level you pair it with. A fixed thinking budget (`ThinkingConfigEnabled` with `budgetTokens`) gets a 400 as well. So either leave `.thinking(...)` out or send the adaptive config, and adjust thinking depth with the effort setting in `OutputConfig`.